From days, weeks or months down to hours: that is the change Anthropic reports in the time needed to create and test a phishing detection fix after a miss. The clock starts when detection fails and stops when a fix has been built and tested. Claude handles the diagnosis and proposes the fix, in a loop that ran on Claude Opus until it was moved to Claude Fable in November. The figure comes from Anthropic's case study on Doppel, the anti-phishing company that built the system.